Project installs launched by an `npx` tool or an `npm run` script can break with `EALLOWSCRIPTS` on npm 12.0.x after Claude Code is added to `allow-scripts`, the user npm setting that permits its install scripts. For that reason the version check comes before the setting is saved. When `npm --version` reports 12.0.x, bring npm up to 12.1 or later first, for example with the command below; an `EACCES` failure here means switching to Claude Code's native installer, not retrying with `sudo`.

```bash
npm install -g npm@latest
```